The Shopify plugin for Claude includes two tools that concern the shop as a whole rather than an individual product, order or collection: `get-shop-info` and `switch-shop`. Both are hyphenated names, and both appear among the 24 tools in the plugin's listing in the Claude marketplace at claude.com/marketplace/plugins/shopify.